An application that wants to know whether a Claude model accepts web search or code execution can ask the Claude API before it sends a request with those tools. Both `GET /v1/models` and `GET /v1/models/{model_id}`, the two Models API endpoints, have carried the answer per model since October 6, 2026. The place to look in the response is `capabilities.server_tools`.